On the whiteboard for a wedding seating-chart tool, an arrow runs from "linked" to "signed out" with no label, because nobody knows what should trigger it. Couples log in with their Claude accounts, and the server renews their access in the background.

In Sign in with Claude, a beta whose behavior can change, the label is `invalid_grant`. The tool's lasting link to a user's Claude account is a sign-in connection, made when the user approves offline access. Anthropic sends the app no notification when that connection ends, so the arrow can't wait on an incoming message. When a token refresh returns `invalid_grant`, the tool marks the user as signed out and sends them to sign in again with offline access. If tokens live on each device, the user should start that sign-in, since it ends their tokens on other devices.